**Running the export script with no arguments on Windows**

`export-addin-data.ps1`, the Windows export script in the claude-for-msft-365-install plugin, prints what it finds when it is run without arguments. Its output shows which Office account folders for Claude Office add-in data exist on the machine, and it labels each one. The invocation is:

```powershell
.\scripts\export-addin-data.ps1
```

The listing is useful because the add-in's Windows storage path includes the signed-in Office account.